**Our gateway logs showed zero errors when we trialed the new Claude Code version, so the upgrade changes nothing for developers, right?**

Not necessarily. Behind an LLM gateway, three areas depend on the installed Claude Code version and can change with no error at all. Each has a setting that holds it steady:

- **Feature-flag defaults**, for sessions that don't fetch flags from Anthropic: the version pin, `requiredMaximumVersion` or `DISABLE_UPDATES`.
- **Model capability assumptions** for model IDs the version doesn't recognize: route Anthropic model IDs at the gateway, add a `modelOverrides` entry, or, on a cloud provider connection, declare a pinned model's capabilities.
- **Default model and aliases**: `ANTHROPIC_DEFAULT_MODEL` (Claude Code v2.1.236 or later) and the `ANTHROPIC_DEFAULT_*_MODEL` variables.

A clean error log says nothing about these three.